Why would prompt inspection stop when only uploads were failing? In a Claude Enterprise organization that uses Inference hooks with file checks (beta) turned on, a failed check on a file counts the same way as a failed check on a prompt or tool call. Enough sustained failures attributable to the AI security server end file, prompt and tool call checks all at once. They all feed a single circuit breaker, and a trip is never limited to one kind of check.